The `host="0.0.0.0"` argument to `mcp.run()` in the MCP Python SDK opens an MCP server to requests from the network. Without it, only programs on the same computer can reach the server.

```python
mcp.run(
    transport="streamable-http",
    host="0.0.0.0",
    transport_security=security,
)
```

Here `security` is a `TransportSecuritySettings` object whose `allowed_hosts` lists the permitted hostnames. To run the same code on your own computer, add `"localhost:*"` to that list and leave out `host="0.0.0.0"`, so that nobody else on your network can reach the server.